A solo developer making a tabletop-campaign companion on the Claude API has read that refused requests can be retried on another model at lower cost. His requests send no special headers, and he doesn't see why a dated string should be needed for something the API already knows how to do.

The string is a beta header. On Claude Platform, beta headers give access to experimental features and new model capabilities before they become part of the standard API. Fallback credit, the retry discount he read about, is in beta on select models, so his code opts in with `fallback-credit-2026-07-01`.

He sends that header on the first request and on the retry, then puts the refusal's `fallback_credit_token` on the retry. The feature exists only on the Messages API: Managed Agents doesn't offer it, and batch processing neither returns nor redeems tokens.